**Q: How do we clear "Unapproved permissions requested" on the Claude Slack app so Claude Tag setup can continue? I've heard of two routes and don't know which is better.**

Either works, because both grant the same permissions and neither requires uninstalling first. A Slack workspace admin picks one:

* In Slack, go to **Settings & administration** → **Manage apps** → **App requests** and approve the Claude request.
* Open Claude for Slack (https://claude.com/claude-for-slack), click **Add to Slack**, and approve the consent screen.

To confirm the result, send `@Claude connect` in Slack. If the approval worked, Claude returns a pairing code, the code used to link the workspace to your Claude organization, and doesn't mention the installation again.